Calling Claude through AWS from an SDK starts with picking the client that matches the offering. Amazon Bedrock's `bedrock-runtime` takes `AnthropicBedrock` or the Bedrock SDK, and `bedrock-mantle` takes `AnthropicBedrockMantle`. Claude Platform on AWS has its own client, in beta. Go code uses `anthropicaws.NewClient()`, Java uses `AwsBackend`, Rust uses `aws::Client`, Ruby uses `Anthropic::AWSClient`, PHP uses `Anthropic\Aws\Client`, C# uses `AnthropicAwsClient` and TypeScript uses `AnthropicAws`. The base name of that client is `AnthropicAWS`.